**Q: A coworker told me I have to install ripgrep myself before Claude Code can search my files. Is that right?**

Usually not. Your coworker is correct that ripgrep, a search tool, is a dependency of Claude Code, but it normally comes included with Claude Code, so a separate install is typically unnecessary. Install Claude Code first and see whether search works in your project.

The word to notice is "usually": ripgrep is included in most cases, but that is not guaranteed for every setup. If search fails, Claude Code's search troubleshooting guidance is the place to go next.